# Decision guide: proving that a webhook endpoint wants MCP events

Under the MCP Events extension (SEP-3415, created 2026-10-05, Final), a server MUST NOT start delivering to a callback URL until the endpoint's intent is confirmed. Signatures do not settle this. The HMAC secret comes from the client, so it blocks forged deliveries, yet an attacker can still subscribe a victim's URL under a secret of their own and flood it with POSTs. Any one of four methods satisfies the rule.

**Verification handshake.** Before activating delivery for an unverified `(principal, url)` pair, the server POSTs a signed envelope, `{"type":"verification","challenge":"<nonce>"}`, whose nonce is single-use and short-lived. The endpoint returns `{"challenge":"<nonce>"}` in a `2xx` body. Delivery begins only if a constant-time comparison matches.

**Server-configured allowlist.** This works when the URL matches an allowlist set up on the server.

**Out-of-band verification.** The server has already confirmed the URL through its own mechanism, such as registration and confirmation in its dashboard.

**Well-known document.** The callback URL's `https` origin serves `/.well-known/mcp-webhook-receiver.json`, listing the path prefixes that accept deliveries:

```json
{"receivers": ["/hooks/"]}
```

A covered URL counts as verified with no challenge POST, since control of the origin serves as proof. The server retrieves the file over the SSRF-hardened path it uses for deliveries and MAY cache it per origin for a bounded time, honoring HTTP caching headers. The resulting verification is still recorded per `(principal, url)`.

| Receiver's situation | Method to use |
| - | - |
| Gateway or integration platform fronting many subscriptions, able to publish same-origin static content | Well-known document |
| Cannot publish documents on the delivery origin | Handshake, allowlist or out-of-band verification |